Current Standard of Care, subsection B of the protocol Background in Anthropic's clinical-trial-protocol skill (healthcare plugin), describes the first-line drugs, devices and procedures in use. It reports outcomes from pivotal trials, cited by NCT number (a trial registration identifier) from the skill's Step 1 research, with response rates, survival data and symptom-improvement statistics. It then lists limitations: the percentage of responders, safety and tolerability issues, practical barriers such as cost and access, and unmet needs in subgroups.